A web developer for a garden supply shop has to place the spring catalog inside a page about seeds. He wants it to adapt to phone screens and to open at the seed section, which begins well into the catalog.

The Flipsnack connector for Claude can generate the HTML embed code for a collection, meaning the markup that shows a Flipsnack flipbook inside another web page. The code can be generated with fixed dimensions or with responsive ones, and with a starting page.

For this job the developer asks Claude for responsive dimensions and gives the page number where seeds begin as the starting page. If the layout had a box of set size, he would ask for fixed dimensions. He pastes the resulting HTML into the site. The tool list includes `collection_get_embed`.